Paternity and integrity rights, known as moral rights, may not be fully assignable or waivable in EU member states, Canada and much of the civil-law world. The United States recognizes them only narrowly, for visual art under VARA (the Visual Artists Rights Act). This contrast is how the `/ip-clause-review` skill, in the ip-legal plugin of Anthropic's claude-for-legal repository, summarizes moral rights in its jurisdiction note, where Claude is told to flag agreements that implicate them.